**My team lead wants me to take Claude Code in Action and asked what I'll be able to do afterward. What's the practical outcome supposed to be?**

The goal of this Claude Academy course is that you can hand Claude Code hours' worth of work, step away from the machine, and later review what it did with confidence. To get there, Claude Code in Action teaches you to scope and steer long sessions, write instructions Claude will follow, enforce rules that can't be skipped, pass work to hands-off and scheduled runs, and verify the output of runs that nobody watched. It is aimed at developers who already use Claude Code for single prompts.